**Choosing Microsoft sign-in behavior in Claude Desktop**

Two sign-in choices became configurable in Claude Desktop on 2026-07-07 with v1.19367.0. One picked between `device-code` and `browser` for the Entra ID sign-in flow. The other set the Microsoft 365 native sign-in broker to `auto` or `disabled`. In JSON they sat in separate objects:

```json
{
  "inference": { "credential": { "authFlow": "browser" } },
  "authentication": { "microsoftAuthBroker": "disabled" }
}
```

As device management (MDM) keys for a plist or the registry, the Entra ID flow is named `inferenceFoundryAuthFlow` and the broker setting is named `microsoftAuthBroker`.